With the reasoning-loss bug in a car-maintenance advisor on Claude Opus 5.5 nearly fixed, a developer proposes turning the recorded chats into a regression eval set and checking it in beside the code.

The recordings are preserved-thinking captures: exact Claude API request bodies used to find edits that invalidate replayed `thinking` blocks. They hold real user conversations and cannot be redacted, since the check compares bytes. Four handling rules apply:

- Keep captures outside the repository, or have version control ignore them.
- Never commit the captures, nor any eval set derived from them.
- Run the scripts (`prefix_diff.py` and `drop_block_probe.py`) only on a machine that may hold that data.
- Delete the captures when the work is finished.

The second rule covers this proposal directly. The eval set stays uncommitted, and the developer removes the captures after the final measurement.